**Comparing Zoom's Summary and Recordings Endpoints**

Zoom AI Companion, as described in the "AI Companion Integration" guide of the Zoom plugin in Anthropic's knowledge-work-plugins repository, offers auto-generated meeting summaries, meeting transcripts, real-time transcription, smart recording highlights and conversation archives. The first two are fetched from different REST endpoints on `https://api.zoom.us`.

| | Meeting summary | Meeting transcript |
|---|---|---|
| Request | `GET /v2/meetings/{meetingUUID}/meeting_summary` | `GET /v2/meetings/{meetingId}/recordings` |
| Path parameter | `meetingUUID` | `meetingId` |
| Authentication | `Authorization: Bearer` token | `Authorization: Bearer` token |
| Where the content is | In the response body | In files listed under `recording_files` |

The summary call returns its content directly. The guide's example response carries `meeting_uuid`, `meeting_id`, `meeting_topic`, start and end times for both the meeting and the summary, and a `summary_content` object with `summary`, a `next_steps` list and a `keywords` list. The call depends on Meeting Summary being enabled in account settings, on a Server-to-Server OAuth app with admin scopes, and on a finished meeting whose summary has been generated.

The transcript call belongs to the Cloud Recording API and needs a second step. The example code filters the listed files by `file_type`, requests each `download_url` with the bearer token, and checks `file_extension` to read VTT as text or JSON as JSON.

Three file types pass that filter. `TRANSCRIPT` is the full transcript in VTT or JSON, `CC` is closed captions in VTT, and `SUMMARY` is the AI-generated summary in JSON. A summary can therefore appear by either route, from its own endpoint or as a recording file.